**Questions and answers: who can use MCP elicitation, and what for**

*What does elicitation give a user?*
Elicitation is a way for a Model Context Protocol (MCP) server to ask a user for input during a call. Its practical effect, as Anthropic describes it in the Claude changelog, is that the user can sign off on a step while the call waits. A payment and the deletion of data are the examples Anthropic gives.

*Which plans had it at general availability?*
Pro, Max, and Ultra did. Anthropic's changelog announcement made elicitation generally available on those three plans in both Claude and Claude Code.

*Did Team and Enterprise organizations get it at the same time?*
The announcement treated them separately. When the three plans above reached general availability, elicitation was still rolling out to Team and Enterprise organizations.

*Does it work with every MCP server?*
No. Elicitation works with servers that support it, and that condition holds for Pro, Max, and Ultra as well as for the Team and Enterprise rollout.

*How does a request reach someone using the Claude Code terminal?*
It appears on its own once an MCP server sends it. A user who is asked in the terminal to approve a payment, for example, sees the request when the server issues it.

*Where is answering a request explained?*
The elicitation request docs cover how to answer these requests.